**Q: I marked every tool `defer_loading: true` so Claude starts with none, and now I get a 400. What happened?**

The Claude Messages API expects at least one non-deferred tool in `tools`, meaning one without `defer_loading: true`. An all-deferred array returns a 400 error unless two conditions both hold: the request sends the `inline-tools-2026-09-15` beta header, and `messages` contains a `tool_addition` block (the system-message block that offers a tool). Even then there is a price, because the first tool defined by value, with its full definition in the message, causes one full prompt cache miss.

The simpler fix is to leave one tool non-deferred. A tool search tool qualifies as non-deferred, so having one in `tools` satisfies the rule.